Over several months, Benedikt, a proteomics researcher, built a handful of custom helpers in the Claude Science desktop app, each with its own skills and instructions. Now that the app has closed, he is bracing himself to retype every one of them.

He may not have to. Those helpers are called Specialists, and the Specialists you made come over to Claude as plugins if you use claude.ai/move-claude-science to add your app work to Claude. There is one exception: they don't come over this way if your organization has HIPAA compliance enabled. Benedikt should check whether that applies to his organization. If it doesn't, he goes to claude.ai/move-claude-science, adds his app work, and finds his Specialists in Claude as plugins. On Team and Enterprise plans, an admin may need to allow adding work first.